Which login should a deployment job use to change where a client's retained Claude data goes? The question comes from an engineer at an interior-design mood-board company, whose client, a flooring showroom, holds its own bucket and key. Her first attempt also came back with a 404.

The company is a platform running Enterprise Frontier Safeguards (EFS), in beta, on Claude Models on Google Cloud (Google managed). Settings for a client-held key and bucket live on the client's user profile and are updated through the data controls API, which is in beta too.

Those calls take an access token, and the token must belong to a user or a service account that has the admin role in the company's Anthropic organization. A service account with that role therefore suits the deployment job. When the calls return a 404 error, the step to take is asking the Anthropic account team.